`no implementation for command.register` is the rejection a Claude Code mod's `session.start` hook gets in a test when it calls `$.command.register` and no stub (a hook registered with `on` to answer for Claude Code) handles it. The `claude-code/testing` kit then skips the hook, and the code following that call never executes. This does not fail the test right away. The skipped hook shows up under `the engine reported:` only when a later check fails. This stub prevents the rejection:

```typescript
on('command.register', () => ({ value: undefined }))
```